A retirement specialist is looking at a couple in their sixties and sees several things worth raising. She has one meeting coming up and wants to know which single step matters most, with reasoning she can stand behind.

The `next-best-action` skill in Zocks Advisor Intelligence, a plugin in the Claude marketplace, performs a deep analysis of a single household. It names the one highest-value next action and proves why. The issues it considers include unused tax space, a closing Roth conversion window, RMD and IRMAA sequencing (required minimum distributions and income-related Medicare premium adjustments) and Social Security. The result is one named action with its justification, which matches her question.

The analysis is built exclusively on Zocks' structured meeting intelligence. Without the Zocks MCP connection, which links Claude to Zocks, the skill refuses to run, and no transcript upload or other connector can substitute.